**Q: I run our Claude Desktop setup in the Enterprise Admin Console. Now that Claude Code and the Office add-ins are in there, I assume everyone can already sign in to our organization from them?**

Not until someone enables it. Signing in to the organization from Claude Code or from the Claude for Microsoft 365 add-in stays off until an admin turns it on. You do that in the Enterprise Admin Console, the same console you use for Claude Desktop. Anthropic announced this on November 20, 2026 as a beta, covering Claude Code and the add-ins for Excel, PowerPoint, Word, and Outlook.